**Is spot-checking a few Access Transparency events enough, and what does "no candidate matches" mean?**

A complete run checks every new Access Transparency event that the Activity Feed serves, not a sample. For each one, rebuild its candidate leaves (an event can need more than one, because the transparency log, in beta, has several leaf versions). Hash each candidate and fetch the event's inclusion proof. Then walk the audit path from each leaf hash, at the event's index, up to the root hash of your verified checkpoint.

A single candidate that reproduces the root hash verifies the event. When none does, the event you were served is not the event that the log committed.